**Citing a wiring diagram in an equipment PDF**

*Claude handles PDFs, so I assumed a citation could reference the wiring diagram on a page just like it references a sentence. Am I missing a setting?*

No setting exists for that. The citations feature of the Claude API covers text and not images. When you send a PDF with citations enabled, the API extracts its text and divides it into sentences, and those sentences are what Claude can cite. A diagram, photo or any other image embedded in the PDF can't be the target of a citation. The written installation steps in your equipment manual remain citable, and citations to them include a page number range that starts counting at 1. Plan your interface so that it doesn't expect citations pointing at the diagrams.